Salon owners subscribe to a booking assistant built on the Claude API. The developer's mockup of the admin screen has an editable box containing the text that tells Claude how to behave, plus checkboxes for picking which lookups and actions it may call. It would save him many support emails.

Both controls work against a non-promptable classification, which on Claude Platform requires limits that the product enforces. One guardrail for limiting instructions is that the builder writes every instruction. End customers, here the salon owners using the offering, shouldn't change the system prompt or choose Claude's tools, even as an option. The editable box is system prompt access, and the checkboxes are tool selection. To follow the guardrail, he removes both from the admin screen, keeps the system prompt under his own control, and decides himself which tools Claude gets, connecting only those the booking task needs.